**Q: I'm new to this and a little nervous. The Month-End Closer agent has a worker named `poster`, so it books journal entries straight into our ledger, doesn't it?**

It doesn't. In the Month-End Closer managed-agent template from Anthropic's anthropics/financial-services repository, journal entry (JE) drafts are staged, not posted to the general ledger (GL). What `poster` produces is the close package, an `.xlsx` file whose name includes the entity and the period:

```
./out/close-package-<entity>-<period>.xlsx
```

The worker's permissions match that role. It has the `Read`, `Write` and `Edit` tools and no connectors. The one connector in the template, internal-gl, is read-only and belongs to the `rollforward` / Orchestrator tier.